**Questions and answers on approvals in the Adobe Workfront plugin for Claude**

*How does the plugin's listing describe it?*
According to its listing in the Claude marketplace, the plugin makes Adobe Workfront a native part of a user's AI workflow. The listing describes "an AI-powered work management agent that helps you stay on top of deadlines, surface risks, and move work forward faster."

*Which tools work on approval workflows?*
Four do. They are `approvals_get_approval_info`, `approvals_create_or_update_approval_workflow`, `approvals_create_approval_from_template` and `approvals_delete_approval_stage`. Going by their names, they retrieve approval information, create or update a workflow, create an approval from a template and delete a stage.

*Can approval templates be managed as well as used?*
Yes. Apart from the tool that creates an approval from a template, the plugin lists four tools for the templates: `approvals_list_templates`, `approvals_search_template_by_name`, `approvals_create_template` and `approvals_update_template`.

*What is the difference between creating a template and creating from a template?*
The names point to different results. In `approvals_create_template` the thing created is a template, and in `approvals_create_approval_from_template` the thing created is an approval.

*Does the plugin send reminders?*
It lists two tools for approval reminders. The name `approvals_send_reminder_to_participants` addresses participants, and the name `approvals_send_reminder_to_undecided` addresses those who are undecided. No other tool name in the plugin's list uses the verb "send".